**Q: I assumed Claude's nonprofit marketing examples were aimed at organizations with a communications team. We don't have one. Is there anything relevant to me?**

That assumption doesn't match the Claude Academy tutorial "Plan a year-end campaign with Claude." Its main character is an operations lead, and her organization has no marketing staff at all. She still has a year-end campaign to plan, and she has five hours a week to do it. The tutorial shows her working in Claude Cowork under exactly those constraints. If you handle operations and the year-end campaign has landed on your desk, the scenario is close to your own.